Tomasz is planning a trip to his sister's wedding and also needs to buy a suitcase. He wonders whether the web tool he added to Claude can help him look for airfares and see which seller is cheaper. That tool is the Parallel plugin for Claude, and its marketplace listing mentions both tasks: users can search flights, and they can use a feature called Shopping for price comparison. There is a condition attached. The listing's sentence reads, "Eligible users can search flights and use Shopping for price comparison." The two features are thus offered to eligible users, and the listing does not promise them to everyone who adds the plugin. If Tomasz is an eligible user, flight search applies to the trip and Shopping applies to comparing suitcase prices.